**Any way to test Claude API federation from a shell in my EKS pod, before involving application code?**

Run the Workload Identity Federation token exchange yourself with curl. Read the projected service-account token from its file, then POST it as the `assertion` to `https://api.anthropic.com/v1/oauth/token` along with the JWT bearer grant type and your four IDs:

```bash
JWT=$(cat "$ANTHROPIC_IDENTITY_TOKEN_FILE")

curl -sS https://api.anthropic.com/v1/oauth/token \
  -H "content-type: application/json" \
  -d @- <<JSON
{
  "grant_type": "urn:ietf:params:oauth:grant-type:jwt-bearer",
  "assertion": "$JWT",
  "federation_rule_id": "$ANTHROPIC_FEDERATION_RULE_ID",
  "organization_id": "$ANTHROPIC_ORGANIZATION_ID",
  "service_account_id": "$ANTHROPIC_SERVICE_ACCOUNT_ID",
  "workspace_id": "$ANTHROPIC_WORKSPACE_ID"
}
JSON
```

This assumes that the Pod spec sets those environment variables. A response containing an `access_token` means the exchange succeeded.